# Worked example: adapting the veloVI pipeline to a multi-batch dataset

A researcher has an AnnData object `adata` with `spliced` and `unspliced` count layers, and its cells come from several batches. She is following the veloVI reference of the scvi-tools skill in Anthropic's bio-research plugin, where veloVI is the deep learning model for RNA velocity.

Her starting point is the reference's complete pipeline function:

```python
def run_velocity_analysis(
    adata,
    spliced_layer="spliced",
    unspliced_layer="unspliced",
    n_top_genes=2000,
    max_epochs=500
):
```

It leaves her object alone by operating on a copy, and it hands back two things, the AnnData with velocity and the trained model. Inside, it runs `scv.pp.filter_and_normalize(adata, min_shared_counts=20, n_top_genes=n_top_genes)` and then `scv.pp.moments(adata, n_pcs=30, n_neighbors=30)`, because some visualizations need moments. Next it passes the two layer names to `scvi.model.VELOVI.setup_anndata`, builds `scvi.model.VELOVI(adata)`, and calls `model.train(max_epochs=max_epochs, early_stopping=True)`.

The function takes no batch argument. For multi-batch data the reference includes the batch in the model at setup, so she runs this step herself:

```python
scvi.model.VELOVI.setup_anndata(
    adata,
    spliced_layer="spliced",
    unspliced_layer="unspliced",
    batch_key="batch"
)

model = scvi.model.VELOVI(adata)
model.train()
```

Suppose training stops with a memory error. The troubleshooting table blames a large dataset and advises reducing `batch_size`. That is an argument of the training call, which the step-by-step version of the workflow sets to 256, and it is unrelated to `batch_key`. Suppose instead that training finishes and the streamlines are noisy. The table's cause is too many genes, so she repeats preprocessing with `n_top_genes` below the default of 2000.